Veto authority in the Model Context Protocol (MCP) project, along with the power to appoint Core Maintainers, rests with a role reserved for the project's founders. Its holder also has every privilege a Core Maintainer has. Succession is the only way the role changes hands. In SEP-2148, "MCP Contributor Ladder", created on 2026-01-15, this ultimate project authority is called the Lead Maintainer.